**One of our servers uploads scans to the Claude Files API. Can a second server fetch them from there by ID, like a shared drive?**

No. Files that you upload yourself can't be downloaded from the Files API, so it won't move scans between your machines. Downloading works only for files created by the code execution tool or by skills. Your uploads can still be referenced in Messages API requests through their `file_id`.

When a file does come from code execution or a skill, the Python SDK's `client.files.download(file_id)` returns a content object, and that object's `write_to_file` method saves it locally:

```python
file_content = client.files.download("file_011CNha8iCJcU1wXNR6q4V8w")
file_content.write_to_file("output.txt")
```

The Files API is out of beta: `client.files` needs no beta header and requires SDK 0.124.0 or later. It isn't available on Amazon Bedrock or Google Vertex AI.